**Q: Say someone asks Claude for a file in a folder that my MCP server wasn't given access to. What does the user end up seeing?**

On a Model Context Protocol (MCP) server that enforces roots, meaning the local files and folders it has been approved to access, an attempt to reach a file outside them gives Claude an error. Claude can then tell the user that the file isn't accessible from the current server configuration. For example, with Desktop as the only root, a request for a file in Downloads would produce that error. This outcome depends on your server code, because the MCP SDK doesn't enforce root restrictions automatically and you need to implement the check yourself.